**An old card can stay stored after it leaves Claude's billing page**

After a subscriber enters a new card on a Claude Pro, Max, or Ultra web subscription, the earlier card stops appearing on the billing page, which lists the current default card alone. Charges to the earlier card also end. Neither change means it was deleted, since Anthropic's payment processor may still have it stored. Settings > Billing offers no separate control for removing a card, so anyone who needs the earlier one fully taken off the account should contact Claude's support team.